# A hallway conversation about spreadsheets and Skills

*Marta leads a finance team that works in claude.ai. Dev is an engineer who uses Claude Code.*

**Marta:** I asked claude.ai for a budget spreadsheet and got one. Did someone install something for us?

**Dev:** Nobody had to. That's a pre-built Agent Skill, one of Anthropic's packages of instructions for PowerPoint, Excel, Word and PDF. On claude.ai they're active when you create documents, with no setup.

**Marta:** Could we add one with our own reporting rules?

**Dev:** That would be a custom Skill, and it has requirements. You upload it as a zip file, code execution must be switched on, and the plan has to be Pro, Max, Ultra, Team or Enterprise.

**Marta:** You must get the Excel one in Claude Code too.

**Dev:** I don't. claude.ai and the Claude API each support pre-built and custom Skills, but Claude Code supports custom Skills without those four document Skills. It does bundle some commands and Skills of its own. The open-source Claude API skill is one of them.

**Marta:** Suppose we automate these reports later. Where else do Skills exist?

**Dev:** Besides the Claude API, Claude Code and claude.ai, they're in Claude Managed Agents, where you attach them in the agent's `skills` array or load them from a GitHub repository mounted on the session. Some cloud platforms offer them as well: Claude Platform on AWS, Claude Models on Google Cloud (Anthropic managed), and Microsoft Foundry for Hosted on Anthropic deployments only.

**Marta:** Would we relearn everything for a cloud platform?

**Dev:** Mostly no. What's true of Skills on the Claude API holds there too. We would check two things, how custom Skills are shared and that platform's availability notes, because the exceptions fall in those areas.